Revoking a Claude Code session token, runner token, agent proxy key or runner pool key produces an entry in the Claude Compliance API, and the same activity type serves all four. The entry shows that a revocation happened but never contains the credential. In results from `GET /v1/compliance/activities`, it is named `claude_code_credential_revoked`.